# Claude Code and the places it runs

Claude Code is an agentic coding tool. It is an AI-powered assistant that acts on a project directly: it reads the codebase, edits files, runs commands, and integrates with your development tools. Developers use it to build features, fix bugs, and automate development tasks. Because it understands the entire codebase, it can work across multiple files and tools to finish a job.

The tool is offered on several surfaces, meaning the different interfaces through which you reach it. These are the terminal, IDE extensions for VS Code and JetBrains, a desktop app, and the web. A Claude subscription works on every one of them. The terminal CLI, VS Code, and JetBrains additionally support an Anthropic Console account and third-party providers.

The terminal CLI is the full-featured command-line version, where you edit files, run commands, and manage a whole project. Its recommended install method is the native install, which updates itself in the background so that you stay on the latest version.

The Claude desktop app is a standalone program that includes Claude Code and runs it outside an IDE or terminal. It lets you review diffs visually, run multiple sessions side by side, schedule recurring tasks, and start cloud sessions. Once it is installed, you open Claude, sign in, and click the **Code** tab.

Claude Code on the web needs no local setup and runs in the browser at claude.ai/code. It fits long-running tasks that you start and check on later, repositories that you don't have locally, and several tasks run in parallel. Desktop browsers can use it, and so can the Claude app for iOS and Android.